**Q: My agent built with the Claude Agent SDK is slower and pricier than I'd like. Is there a setting for how hard Claude thinks?**

Yes, the `effort` option. In both the Python and TypeScript Agent SDKs, `effort` controls how much reasoning Claude applies. The trade-off happens inside each response: greater reasoning depth costs latency and tokens. Lower effort levels use fewer tokens per turn, where a turn is one pass through the agent loop, and that reduces cost.

Check one condition before relying on it: not all models support the effort parameter, so confirm that the model running your session does. The option is a field on `ClaudeAgentOptions` in Python and on `Options` in TypeScript.